**Comparison: the Enterprise Admin Console, MDM profiles and bootstrap servers**

An organization that runs Claude Desktop on a third-party cloud has had one more way to administer it since September 8, 2026, when Anthropic announced that admins can manage the app from the Enterprise Admin Console. This page compares that console with the two methods it sits beside.

| Method | What the admin does | Status in the September 8, 2026 announcement |
|---|---|---|
| MDM (mobile device management) profile | Pushes a profile | Still works |
| Bootstrap server | Runs a server | Still works |
| Enterprise Admin Console | Manages Claude Desktop from a web console | Optional, in beta |

The practical difference lies in what the admin no longer has to do. An admin who uses the console can manage Claude Desktop with no MDM profile to push and no bootstrap server to run. Settings reach people at sign-in: each person's app picks up its configuration when that person signs in.

Choosing the console leaves inference where it is. Model requests continue to go to the organization's inference provider, the cloud service that handles them, on Amazon Bedrock, Google Cloud, or Microsoft Foundry.

Because the console is optional and both other methods remain functional, adopting it is the organization's decision. An admin weighing that decision should note that Anthropic released the console as a beta.